Lena, a paralegal at an events company, receives agreements in every form. One arrives as an attachment, another as a web link, and a third as text in the body of an email. She wants to know whether her AI review tool can take all three and what it will need from her.

The `/review-contract` command in Anthropic's Legal Productivity Plugin (GitHub repository anthropics/knowledge-work-plugins) accepts a file upload, a URL or pasted contract text. She starts it by typing:

```
/review-contract
```

The command asks for context: which side she is on, the deadline and the focus areas. A sample answer from the plugin's README reads: "We are the customer, need to close by end of quarter, focus on data protection and liability". It then reviews the contract clause by clause against the configured playbook, her team's standard positions. A licensed attorney should review the analysis before it informs legal decisions.